A warehouse management team has written instructions telling Claude to open inventory files, run a few shell commands and post a summary to a web address. Each step looked harmless when the reviewer read it alone, so she ticked them off one at a time.

The instructions form an Agent Skill, a directory built around a `SKILL.md` file. Directing Claude to use bash, file operations or other tools is a Medium-concern risk in enterprise review, and it calls for examining which operations are performed.

The review checklist asks for a full inventory before deployment: every bash command, every file operation and every tool reference. It also asks the reviewer to consider the combined risk when a Skill uses file-read and network tools together. The warehouse Skill does both, so the file reading and the posting need to be judged as a pair. Network access patterns are separately rated High concern.